**Where `content_mode` and `max_content_bytes` appear**

A developer parsing a telemetry destination from the Claude API will not find `content_mode` or `max_content_bytes` at the top level of the example object. Both are nested one level down, next to an `enabled` flag and an `endpoint_url`. The example value of `content_mode` is `"metadata_only"`. In the example response of List Telemetry Destinations (`GET /v1/organizations/telemetry_destinations`), the object that groups all four is the destination's `traces`, which gives these paths:

```
traces.content_mode
traces.enabled
traces.endpoint_url
traces.max_content_bytes
```